**Q: I keep tabbing out of Claude to poke at my cluster by hand. Is there a plugin that would let Claude talk to Kubernetes directly?**

Yes. The Kubernetes MCP Server, listed in the Claude plugin marketplace on claude.com, does this. Its listing describes it as an "MCP server for interacting with Kubernetes clusters via kubectl." An MCP server gives Claude a set of named tools to call, and this one connects to a Kubernetes cluster and manages it. The work goes through kubectl, the Kubernetes command-line tool, so kubectl has to be installed and in your PATH. Once the server is connected, tools such as `kubectl_get`, `kubectl_apply` and `kubectl_logs` let Claude list resources, apply YAML manifests and fetch logs from the cluster.